**Pre-merge checklist: a Claude API loop that handles async tools**

An async tool is a slow tool whose call is answered right away with `status: "running"` (a running result), with the real output sent afterward (a late result). The checks below apply in any SDK language.

**Loop ownership**

- [ ] The loop is written by hand. The SDK tool runner (beta) has no support for async tools.

**Stop reasons**

| `stop_reason` | What the loop does |
|---|---|
| `tool_use` | Runs the tools and continues |
| `pause_turn` | Continues without running tools |
| `compaction` | Continues without running tools; relevant if `pause_after_compaction` is set |
| `end_turn` | Stays alive if a call is still running, so that the call's result can be sent |

**Message history**

- [ ] On `tool_use`, `pause_turn` and `compaction` turns, the whole `response.content` is appended. Keeping only the text would lose the `tool_use` blocks.
- [ ] Each `tool_result` carries the `tool_use_id` of the call that it answers.
- [ ] Resumes after `pause_turn` are capped.

**Preserved thinking**

Preserved thinking involves a prefix check, which changes to earlier content can fail. Sending running results and late results passes it. Look for code that makes edits like these, which can fail it:

- [ ] Adding the wait tool entry, or changing it.
- [ ] Altering a result positioned before a response that contains a thinking block.
- [ ] After a compaction summary, removing or changing a call that was still running at that point, or the most recent result for that call before the summary.

These are examples and not a complete list. What follows a failed check varies by model, so confirm the behavior for the model that the agent uses.